**Client-side fallback versus server-side fallback**

Client-side fallback has the Claude SDK retry a refused request, whereas server-side fallback (beta, Messages API) has the API do it within one call. Pick client-side fallback in two cases: when the SDK should own the retry, or when the model or platform in use isn't among those that server-side fallback supports. A third route exists for apps whose own logic decides which model comes next. There, the app itself resends the refused request to another model.